**Programs from your branch during a `/ship` or `/steward` watch**

Programs from your branch, such as your tests, are run by Claude during a watch, which is Claude's ongoing work on your pull request from a Claude Code session. These programs run on your computer with your credentials, and they can merge or force-push. Claude Code checks only the command that starts a program, and it makes that check under the session's permission mode.